**The `instructions` parameter of Create a Dream**

`instructions` is an optional body parameter of `POST /v1/dreams`, the Claude API's beta endpoint for starting a dream. A dream is an asynchronous job that reads past sessions and a memory store and writes a reorganized version of the store. The parameter holds guidance, from 1 to 4,096 characters, that steers two things: how the dream reads the sessions and how it organizes the output memory store.

```json
"instructions": "Group the memories by project."
```